Rafael has been running an informal chat with a few people who use the Model Context Protocol (MCP) in the same niche. He would like the community to recognize it as an official place for discussing that topic.

What he wants is an MCP Interest Group, a group for discussing problems around an MCP sub-topic. SEP-1302, a proposal created on 2025-08-05, describes how one is created. Rafael fills out a template in the #wg-ig-group-creation Discord channel. A community moderator reviews it and calls a vote in the private #community-moderators channel. A majority positive vote by members over a 72-hour period approves the group.

Approval can be reversed at any time, for example after more input comes in, and core and lead maintainers can veto. SEP-1302 is a Final historical record that does not reflect later changes.